**I never wrote any 429 handling, since the Claude SDK retries for me. Am I covered?**

Not for every 429. One case defeats the SDK's automatic retries completely: your organization reaching the monthly spend cap of its usage tier. The Claude API then pauses usage and answers with HTTP 429 and `rate_limit_error`, with no `retry-after` header. Each retry fails, whether the SDK sends it or your own code does, until access resumes.

Access comes back at 00:00 UTC on the first day of the next month, or earlier if the organization obtains a higher limit; moving to a higher tier restores it. On the Messages API, detect this case through `error.details.error_code` being `enforced_spend_limit_reached`, and stop retrying when you see it.